"Support needed" is too vague an ask for leadership, and "Decision on X by Friday" is the specific form to use instead. Likewise, a count of standups held or tickets resolved describes the journey, whereas "we shipped X and it moved Y metric" states the conclusion that should come first. Both pieces of advice appear among the tips for executive updates in stakeholder-update, a skill in Anthropic's Product Management plugin.